The managed-agents beta header is what makes the thread endpoints of Claude Managed Agents reachable. They are beta-gated, so for a request that lacks the header they don't exist, and a stream URL such as `GET /v1/sessions/{sid}/threads/{tid}/stream` returns 404. The header is not the only suspect. A stream URL also returns 404 when its path is wrong or when an ID in it is wrong, so all three deserve a check.